**Knowledge Capture and Meeting Intelligence**

Knowledge Capture and Meeting Intelligence are two of the four specialized Notion Cookbook skills included in the Notion plugin for Claude Code. Each has its own job. Knowledge Capture is for organizing information, while Meeting Intelligence is for processing meeting notes. The plugin's other two skills are Research Documentation and Spec to Implementation.